**Claude's multilingual capabilities in content moderation**

Claude's multilingual capabilities let it classify content in various languages without separate models or extensive translation processes. For a product with a global customer base, this streamlines content moderation. The alternatives add work for every supported language: traditional machine learning approaches typically require a separate model or an extensive translation process for each one, and human moderation requires hiring a workforce fluent in each.